Three days after IT switched the SSH client, Joel's Windows laptop still uses the old one for the simulation server he works on. He is a mechanical engineer who never closes Claude Desktop, and his connection has stayed up the whole time.

In Claude Desktop's SSH remote sessions, a connected host keeps its client until the connection drops, which can take days. To apply a change to `sshTransport`, the key that chooses between OpenSSH and the built-in client, at once on a Windows device, the user quits and reopens Claude Desktop.

Restarting carries a risk. The reopened app can fail to rejoin the engine, and a turn that still runs on the host is then cut short. Joel has Claude partway through a long task, so he lets that turn finish, then quits the app and opens it again.